**Session threads of a run: created and archived by the server**

Session threads are where the agents of a workflow run do their work in Claude Managed Agents (beta). A workflow run executes a program that the session's agent wrote. The server creates these threads as the workflow needs them, and it also archives them, so the client has no cleanup to perform. A client request to archive one while its run is open, running or idle, returns 400 with `error.details.error_code: "workflow_run_open"`. The exception is a thread that the server has already archived.